The only key in a pottery studio's booking backend is a Developer API key scoped to the whole organization. Now Claude has to check kiln slots on a private server, and the link to that server was created in one particular workspace. Must the key be replaced?

No. A Messages API request that goes through an MCP tunnel on Claude Platform (the research preview link between a workspace and private Model Context Protocol servers) must be made in the workspace where the tunnel was created. A Developer API key can satisfy that in two ways:

- Keep the organization-scoped key and set the `anthropic-workspace-id` header to the tunnel's workspace.
- Use a key that is scoped to the tunnel's workspace.

The request also accepts a CLI sign-in token for that same workspace, which is an option when the developer has signed in with the CLI.